**Repairing changed grants or a deleted role**

An administrator at a car-rental company tidies up Google Cloud, edits some bucket permissions, and removes a custom role that looked unused. The bucket behind the company's Claude booking assistant then stops receiving new objects.

That bucket is customer-owned storage in Enterprise Frontier Safeguards (EFS), the beta Claude Platform offering that keeps Sealed Safety Data in your own Cloud Storage bucket. The two changes have different repairs.

For changed grants or settings, apply the Terraform setup file again with the same values, and check that the plan destroys nothing.

For the deleted custom role, an apply doesn't restore it. Run this command within 7 days:

```bash
gcloud iam roles undelete
```

The 7 days are the window for the role. A shorter clock applies to the data: restore the bucket within about 46 hours of a request whose write failed, or you can lose that data.